The baseline step of Anthropic's single-agent-loop-kit skill tells Claude to read every failing task and decide whether the app failed or the eval is wrong. Eval bugs are fixed at once, because changing the eval later makes earlier numbers useless. A bug in a check is Claude's to fix. An expected outcome is not: if Claude thinks one is wrong, it lists it at the check-in after the baseline, with what the system did instead, and the person decides. Otherwise the eval drifts toward whatever the system does today, bugs included.